**Claude Code declined to go back into the side checkout**

After some manual tinkering with git settings, Hana, a backend engineer, resumes a Claude Code session interactively and gets `Did not re-enter your worktree <path>`. The directory still exists, so she can't see why the session stayed out of it.

A worktree is a separate working directory that keeps a session's edits apart from the main checkout. This message means Claude Code judged the binding between session and worktree unsafe and refused it. It clears the binding, and the session carries on without isolation.

The specific refusal is part of the message, and Hana needs to read it before acting, because the remedies differ. Some refusals call for recreating the worktree, after salvaging changes from the old directory, which stays on disk. Others call for a different path: an ending that says `it contains the protected checkout` means the directory is a parent of the main checkout and must not be deleted.